**Questions and Answers on the Telemetry Destination Types in the Claude API**

The beta Telemetry Destinations endpoints let an organization register OpenTelemetry destinations to which the Claude API exports spans. These questions concern the types that describe a destination.

*What decides the contents of the exported spans?*
The content mode does. `BetaTelemetryDestinationContentMode` takes the value `"metadata_only"` or the value `"content"`, and it states what the spans exported to that destination contain. The OpenTelemetry export guide from Anthropic covers what each mode includes.

*Why are there two delivery health types?*
They differ in scope. The most recent delivery results recorded for a destination are in `BetaTelemetryDestinationDeliveryHealth`, while those for one signal of a destination are in `BetaTelemetryDestinationSignalDeliveryHealth`. Neither is guaranteed to be current, since the values can lag behind the latest deliveries.

*Does editing or re-enabling a destination clear its delivery results?*
No. The delivery health fields are not reset by changes to the destination's configuration or to its state.

*Does `updated_at` move when new delivery results are recorded?*
It does not. Changes to the delivery health fields leave `updated_at` unchanged.

*What does a caller supply to set a destination's state?*
The caller supplies only the `type`. `BetaTelemetryDestinationStateParams` is either `BetaTelemetryDestinationStateEnabledParams` or `BetaTelemetryDestinationStateDisabledParams`.

*Can a caller choose the reason when disabling a destination?*
No. The `reason` of a disabled state, which says why the destination is disabled, is set only by the API.